**Q: Which sequence motifs does binder-gauntlet flag as chemically risky or easy to cut?**

Two items in the developability profile (Part B) of binder-gauntlet, a skill in Anthropic's anthropics/life-sciences repository, handle this. Item B1 lists chemical liabilities, each with its solvent exposure and whether it lies in the binding interface:

- deamidation, ranked NG ≫ NS > NT/NN
- Asp isomerisation (DG, DS)
- Asp-Pro
- exposed Met/Trp, for oxidation
- N-X-S/T sequons
- free Cys
- N-terminal Gln

Item B5 covers protease exposure. It lists canonical trypsin, chymotrypsin and Asp-N sites that sit in loops with high SASA (solvent-accessible surface area).